**How to work through the delivery-date check in the quote-build skill**

The quote-build skill in the Claude for Manufacturing plugin tests a customer's requested date in five ordered steps, set out in its reference file `date-and-load.md`.

**Step 1. Total the work the job adds.** Work content is setup hours plus run hours, broken out by work centre. The hours for each operation come from its winning rung on the hours ladder, described in `hours-ladder.md`, and that basis has to be named. The file's sample line reads "Cell B: 31.4 h, rung 2, closed-job actuals". If the load check rests on first-principles hours, it must say so. The work centre for an operation is taken from the routing. For a geometry-derived operation, it comes instead from the machine class to work centre map in the Plant context.

**Step 2. Read the existing load.** Look at what is already loaded on those same work centres from now until the requested date.

**Step 3. Check material lead time.** According to the skill, this factor frequently dominates. Its illustration is steel on a four-week lead time, which rules out a three-week delivery whatever the machines are doing.

**Step 4. Check outside processing lead time.** The skill calls this one easy to forget and often the real constraint. Black oxide at five working days a lot is its example, and that is a week the machines cannot recover.

**Step 5. Decide.** Determine whether the requested date survives the four preceding tests.